The Artifact tool in Claude Code handles artifacts written by someone else more cautiously since version 2.1.265. When it reads such an artifact, its summary treats the page as untrusted content. Instructions embedded in the page are flagged in the summary rather than relayed.